The beta header `managed-agents-2026-04-01` has to accompany use of scheduled deployments, which run an agent on a recurring cron schedule through the Managed Agents API. The feature has beta status on every model. It is offered on three platforms: the Claude API, Claude Platform on AWS, and Claude Models on Google Cloud (Anthropic managed).